A Claude Code cloud session runs on a cloud virtual machine, and that VM carries no separate charge. The session does draw on your plan's usage limits. It is counted alongside everything else you do with Claude and Claude Code. This applies on the plans that offer cloud sessions: Pro, Max, Ultra, and Team, plus Enterprise seats that include Claude Code.